**Q: My listener for Claude Managed Agents only quits when it sees `session.status_terminated`. A colleague's quits on every idle event. Who has it right?**

Neither of you does. `session.status_terminated` is one exit condition, but there is a second: a `session.status_idle` event whose `stop_reason` is anything other than `requires_action`. Your loop misses that case, and your colleague's loop wrongly leaves on `requires_action`.

| Event | `stop_reason` | Loop action |
|---|---|---|
| `session.status_terminated` | not checked | break |
| `session.status_idle` | `requires_action` | keep reading |
| `session.status_idle` | any other value | break |

One of those other values deserves care. `budget_reached` ends your loop, yet it is not terminal: the session resumes only if the budget is changed or removed.